**Q: We run a parent organization with several linked child orgs on Claude Enterprise. Can one audit key look up a plugin that lives in a child org, or do I need a key per org?**

One key can do it, provided it's the right kind. Get Plugin in the Plugins API takes an optional `organization_id` query parameter. With a `read:org_audit` or `read:compliance_org_data` key created for all of the parent's linked organizations, that parameter names a child organization to read in place of the organization the key was created in. Give it the child's UUID or its `org_`-prefixed ID:

```
GET /v1/organizations/plugins/{plugin_id}?organization_id={child_org_id}
```

The `read:compliance_org_data` scope works only while the Compliance API is enabled. An organization that isn't a child of the key's parent, or that lacks the Plugins API, returns a 404.